Switching models is not the only control that a person has over responses in the Claude apps. Two further choices exist: how much work Claude puts into each reply, and whether it uses extended thinking or not. The first is a question of amount and is called effort; the second is the thinking setting, a yes-or-no choice about extended thinking.